**When only the result of a step matters**

Some steps in a Claude API agent are self-contained: a precedents lookup for an insurance claim, for example, may pull a large ledger when the main loop needs one line of findings. Clearing stale tool results (context editing) or summarizing older turns (compaction) suits work that runs as a single continuous thread, where earlier steps may be consulted again. For an isolated lookup whose intermediate steps will not be revisited, the alternative is to move it out of the main conversation into a separate messages loop, known as a subagent.